**Where the agent's reply text appears**

To display what the agent wrote, a client of the "Hosting your agent" server (Claude Cookbook, published May 22, 2026) looks into a list of blocks under `content` and reads the `text` field of the block that holds the reply. Alongside that list, the same JSON object reports the `model` (which was `claude-sonnet-4-6` in the notebook's run), a `parent_tool_use_id`, an `error` value and a `usage` object. In the Python Claude Agent SDK, the message with these five fields is the `AssistantMessage`.